An employment lawyer represented only workers when she set up her litigation plugin for Claude last spring. She has since taken on two small employers as clients. Everything else about her practice is the same, and she does not want to answer every setup question again to fix one detail.

In the Litigation Legal plugin, customize covers this case. It offers guided customization of the user's litigation practice profile, the record of how that lawyer works. Its purpose is to change one thing without re-running the whole cold-start interview, the plugin's interview about role, side, risk calibration, landscape and house style. Settings that customize can adjust include practice role and side, where the choices are plaintiff / defense / mixed. She would move her side from plaintiff to mixed and leave the rest alone.